Connecting two remote MCP servers in one Claude Messages API request, with the beta MCP connector, takes two toolset entries, since every declared server needs exactly one reference.

```python
mcp_servers=[
    {"type": "url", "url": "<first server URL>", "name": "docs"},
    {"type": "url", "url": "<second server URL>", "name": "tickets"},
],
tools=[
    {"type": "mcp_toolset", "mcp_server_name": "docs"},
    {"type": "mcp_toolset", "mcp_server_name": "tickets"},
],
```

A request that declares a server and omits its toolset fails validation. The link between the two lists is `mcp_server_name`, whose value in each `mcp_toolset` must equal a `name` from `mcp_servers`.